# Scenario: the Core Maintainers bring their own MCP proposal

Consider a process change for the Model Context Protocol (MCP) that originates with the Core Maintainers. It is written as a Specification Enhancement Proposal (SEP), the design document that describes a feature or process and its rationale.

**Sponsorship.** A proposal coming straight from the Core Maintainers is the usual case for Core Maintainer sponsorship. They agree to sponsor it and pick one Core Maintainer to represent them. No working group has to approve it separately, although the representative does consult the working groups concerned. Outside contributors should not plan on this route, because it is the exception and Core Maintainers generally will not sponsor SEPs.

**Voters.** Agreeing to sponsor does not replace the vote. Every current Core Maintainer may take part, and that includes Lead Maintainers. Emeritus members have no vote.

**Thresholds.** Three outcomes are possible:

- More than half of the Core Maintainers vote in favor, and the SEP is accepted.
- More than half vote against, and it is marked `rejected`. It does not proceed in that form, but the author may rework it using the feedback and submit it again.
- Neither count passes half, and it goes back to `draft` for revision or a later review.

A maintainer who abstains or is absent is not counted as a supporter. Agreement among most of those who attended a meeting is insufficient on its own.

**If the proposal amends governance.** The stricter requirements of the governance amendment procedure have to be met as well. Lead Maintainers keep the authority that they already hold.